The `ttl` field in `cache_control` extends the lifetime of a Claude prompt cache entry. Setting it to `"1h"` selects the 1-hour cache duration in place of the default 5 minutes:

```json
"cache_control": {
  "type": "ephemeral",
  "ttl": "1h"
}
```

The longer duration comes at additional cost. It is available on every platform that supports prompt caching, the feature that reuses stored prompt prefixes.